**Q: I came across the Zoom RTMS constant `STATUS_INVALID_MEDIA_TRANSCRIPT_SROUCE_LANGUAGE`. I assume "SROUCE" really is how the name is listed and I didn't miscopy it? And while I'm here, what's code 40?**

You copied it correctly. The status code reference in the RTMS troubleshooting guide of the partner-built Zoom plugin, in Anthropic's knowledge-work-plugins repository, lists code 43 as `STATUS_INVALID_MEDIA_TRANSCRIPT_SROUCE_LANGUAGE`, with "SROUCE" spelled that way. It means the transcript source language is invalid.

Code 40 is `STATUS_INVALID_RTMS_SESSION_ID`, and it means the RTMS session ID is invalid. So 40 concerns the session identifier, while 43 concerns the source language set for transcripts.